**Worked example: approving two tool calls, then interrupting, in Claude Managed Agents**

A TypeScript client is reading the event stream of a Managed Agents session through `client.beta.sessions.events.stream(session.id)`. The session uses no async tools.

**Two calls arrive.** The stream delivers an `agent.mcp_tool_use` event and an `agent.custom_tool_use` event, each with `evaluated_permission === 'ask'`. The session goes idle because it needs a decision, and the client gives decisions with `user.tool_confirmation`. The client first writes each event's `evaluation` (`type` and `reason_code`) to its audit log. Any value it does not recognize is stored as received, and only known values get special handling.

**Two answers go out.** Each pending event is answered once, so the operator's approval of both calls yields two confirmations with `result: 'allow'`.

**The custom tool still has to run.** Allowing it granted permission and nothing more. The client executes the tool itself and returns the outcome as a `user.custom_tool_result` event.

**The operator presses Stop.** The client sends the interrupt like any other event:

```ts
await client.beta.sessions.events.send(session.id, {
  events: [{ type: 'user.interrupt' }],
})
```

The session goes on working until a safe boundary and turns idle after that, so the interface does not report a stop yet.

**The client waits for a real ending.** It keeps consuming the stream and leaves the loop on either condition:

```ts
if (event.type === 'session.status_terminated') break
if (event.type === 'session.status_idle' && event.stop_reason.type !== 'requires_action') break
```

A final call to `sessions.retrieve()` verifies the state of the session.